Being listed for a Claude Managed Agents session (beta) isn't enough reason for a C# client to fetch a file. Before requesting any content, the client tests whether the entry is marked as available for download and passes over every entry that isn't. Only entries explicitly marked `true` go on to `client.Files.Download(file.ID)`. The property to read on items from `client.Beta.Files.List` is `Downloadable`, tested as the first statement in the loop body:

```csharp
if (file.Downloadable != true) continue;
```